**Q: For server-to-server meeting creation I was going to put `me` in the users path and skip configuring a host. Fine?**

The Zoom plugin's guide "Automatic Skill Chaining: REST API + Webhooks" advises against it. It marks `ZOOM_HOST_USER_ID` as required for S2S (server-to-server) meeting creation and says not to rely on `me` for the host user. Its Node.js example refuses to create a meeting when the variable is missing:

```js
const hostUserId = process.env.ZOOM_HOST_USER_ID;
if (!hostUserId) {
  return res.status(500).json({ error: 'missing_host_user_id', detail: 'Set ZOOM_HOST_USER_ID for S2S meeting creation' });
}
```

When the variable is set, the example URL-encodes that ID and places it in the users path of the meetings request to `https://api.zoom.us/v2`.